**Q: Any way to record what our admins do in a Claude Desktop on 3P deployment?**

Yes, if you manage Claude Desktop on 3P (the desktop app running inference through a third-party provider) with the Enterprise Admin Console. With the console, you can turn on the Compliance API to record administrator activity.

Be careful about its reach before you enable it. Once on, the Compliance API starts recording in every organization under the same parent organization, not only the one you're working in. Check what it captures first, then decide whether to switch it on.